**I'm organizing a session where some people will be in the room and I keep hearing about Menti. I assumed it was just for polling remote viewers on a video call. Is that right?**

That is too narrow. Mentimeter's listing for its Menti plugin in the Claude marketplace says the presentations engage an audience either online or in person. Polling is also only one of the formats: the listing names real-time polls, live quizzes, Q&As and word clouds. According to Mentimeter, participants join from their phone or laptop, and from there they can answer questions, share ideas and contribute in the moment.